# Troubleshooting: A Prompt Reached Claude Without an Inference Hooks Check

**Applies to:** Claude Enterprise organizations with inference hooks turned on.

## Symptom

Claude answered a prompt that the organization's policy would have denied, and the organization's hook server never gave a verdict on it.

## Expected behavior

With inference hooks enabled, Claude forwards every prompt to a server the organization hosts and holds off on generating a response. That server evaluates the prompt against policy and replies with allow or deny, and Claude waits for the reply before going further.

## Likely cause

The server did not produce a usable answer. Three situations count as a failure:

- Claude could not reach the server.
- The server returned an error.
- The server did not answer in time.

In each case the "Failure handling" setting determines the result. Its default is to let the request go ahead without a check, so an outage or a slow response on the organization's server results in unchecked prompts unless the setting has been changed.

## Fix

An Owner or Primary Owner can change the behavior. Under "Failure handling," set "Mode" to "Block the request." From then on, a request is blocked whenever the server is unreachable, errors, or answers too late.

## Trade-off

The two behaviors fail in opposite directions. Under the default, people keep getting answers during a server problem, but the policy is not applied to those requests. With "Block the request," requests the server could not evaluate are stopped, which means users are blocked for as long as the server is failing.